"Couldn't reach the MCP server" is the error that Claude, on claude.ai or in the desktop app, shows when it can't complete the connection handshake with an MCP server used as a connector. The wording suggests a network outage, but that isn't always the cause. The server's hostname may resolve to a private IP address, or a firewall or web application firewall (WAF) in front of the server may be blocking traffic from Anthropic.